A second-year immunology PhD student has a committee meeting coming up and wants something short on paper that shows which choices in her project are locked and what she would do if they fail. The Parameter Fixation Strategy skill produces that kind of record. It is Skill 4 of scientific-problem-selection in Anthropic's bio-research plugin, in the knowledge-work-plugins GitHub repository. Its deliverable is a 2-page Parameter Strategy Document, where parameters are the choices that define a project, such as system, question, tool and application.

Page 1, "Current State and Analysis," holds a parameter inventory, a diagnostic summary of what is fixed, and Goldilocks test results, which give yes or no answers to over-constrained and under-constrained indicators followed by a verdict. Page 2, "Strategy and Contingencies," sets out which parameter to keep, which to let float, and what to do if core assumptions fail.